**Scenario: a user types while a Claude agent is in the middle of a tool turn**

A chat application built on the Claude Messages API offers web search, a server tool that the API runs, and `run_command`, a client tool that the application runs. Claude calls both in parallel, and the response leaves the search waiting until the command's result returns. Meanwhile the user sends "also check disk space".

Placing that sentence in the message that carries the results fails in either position. After the `tool_result` blocks, it ends Claude's turn while the search is still waiting, and the API answers with a 400 `invalid_request_error` that includes ``was found without a corresponding `web_search_tool_result` block``. The tool names differ for other server tools, and programmatic tool calling reports `only tool_result blocks are allowed`. In front of the blocks, the 400 includes `` `tool_use` ids were found without `tool_result` blocks immediately after ``, which is also the error for an omitted result.

The working approach holds the text until a response's `stop_reason` is neither `tool_use` nor `pause_turn`, then adds it as a new user message in the same list. In Python, with the application's own `execute_tool`:

```python
while True:
    response = client.messages.create(
        model="claude-opus-5-6", max_tokens=4096, tools=tools, messages=messages
    )
    messages.append({"role": "assistant", "content": response.content})
    if response.stop_reason == "tool_use":
        results = [
            {"type": "tool_result", "tool_use_id": b.id,
             "content": execute_tool(b.name, b.input)}
            for b in response.content if b.type == "tool_use"
        ]
        messages.append({"role": "user", "content": results})
    elif response.stop_reason != "pause_turn":
        break

messages.append({"role": "user", "content": "also check disk space"})
```

The `tools` list stays constant, because removing the waiting search fails with ``but no `web_search` tool was provided``. This sketch omits container IDs and the handling of other stop reasons, and it assumes that Resumable Messages (beta) are off.